# Help desk FAQ: frequent sign-in prompts in the Claude Desktop Code tab

**A user says the Code tab keeps showing `Sign in again to continue`. When should we act?**
For local, WSL, and SSH sessions, act when the request comes back within three weeks with the same account and organization on the same computer. Have the user check the Claude Desktop version, and update it if it is older than v5.11492.0.

**Why that version?**
Before Claude Desktop v5.11492.0, the Code tab could lose its saved sign-in when a company proxy or gateway answered its background renewal with a JSON error.

**How does the user update?**
Mac users select **Claude > Check for Updates…**. Windows users select **Help > Check for Updates…**, or update through the Microsoft Store if they installed the app from there. Linux users update through apt.

**Our organization turned off auto-updates. What then?**
The user asks an administrator for v5.11492.0 or later.

**The user already runs v5.11492.0 or later and is still asked early.**
That is the point to contact support.

**The card appeared in a Remote Control session. Is it the same issue?**
Look at Trusted Devices in that case, since it can ask for a more recent sign-in.

**The message begins with `Authentication required`. Do these answers apply?**
No. That wording belongs to the Not logged in error in Claude Code, which has its own recovery steps.